An IT administrator is asked to approve a change that renames the company's Model Context Protocol (MCP) tools to follow a standard format. The approval form has a line asking whether the proposal behind the change identified any new risk.

The proposal is SEP-986, "Specify Format for Tool Names", created on 2025-07-16. It lists its security implications as none and states that standardizing the tool name format does not introduce new security risks. She can record that statement on the form, noting its scope: it concerns the naming format, which covers length, case sensitivity, allowed characters and uniqueness. The disruption that SEP-986 does flag is compatibility, since existing names with disallowed characters or excess length do not conform.

SEP-986 has Final status and is a historical record, so the current MCP specification and its changelog remain authoritative.